**Measure, pace, cap and cache: controlling Claude token use**

Knowing a message's size ahead of sending it calls for token counting. Helping Claude pace a whole agentic loop against a stated number of tokens calls for a task budget. A firm ceiling on what a single session spends, in US dollars at public list prices, is a session budget, and in Managed Agents the amount is expressed in cents ("500" equals $5). Selecting precisely which content Claude Platform's prompt caching keeps for reuse means marking individual content blocks with `cache_control`, which creates explicit cache breakpoints.